## Questions and answers: moving from the Claude Code install script to Homebrew on macOS

**My `curl -fsSL https://claude.ai/install.sh | bash` run ended with `curl: (56) Failure writing output to destination`. What broke?**

That command pipes the downloaded Claude Code install script to Bash, and Bash got an incomplete script. Exit code 56 means that the download was interrupted. The related `curl: (23) Failure writing output to destination` means that curl couldn't write to the pipe, usually because Bash had exited early.

**Should I switch installers straight away?**

Check first that you can reach `downloads.claude.ai`. If you can, the failure was likely intermittent and a retry is reasonable. You can also use an alternative method such as Homebrew, although a Homebrew install doesn't update itself by default.

**Homebrew answers `Error: Cask 'claude-code' is unavailable: No Cask with this name exists`. Why?**

A cask is a Homebrew package, and your local cask index dates from before this one was published. Run:

```bash
brew update
brew install --cask claude-code
```

**Why is the installed version behind the newest release?**

An outdated index is the usual cause. The cask choice matters as well: `claude-code` follows the stable channel, typically about one week behind the latest release. The newest version comes from `brew install --cask claude-code@latest`.

**I ran `brew upgrade --cask claude-code@latest` and got `Error: Cask 'claude-code@latest' is not installed.` What now?**

You named a cask that isn't installed. Run `brew list --cask | grep claude-code` and upgrade whichever cask it prints. Empty output means that you have neither.